**Q: I added a broad `Read` allow rule, so `readFile()` in the TypeScript Agent SDK should be able to open anything on disk, right? I keep getting `null`.**

No. `readFile()` serves fewer files than the Read tool, and a broad `Read` allow rule doesn't open the rest of the filesystem to it. It can read two kinds of files: regular files inside one of the session's working directories, such as `cwd` and `additionalDirectories`, and a few of Claude Code's own files for the session, such as tool results. For anything else, the call resolves with `null`.

`Read` rules still work in the restrictive direction: a deny or ask rule blocks a matching path for `readFile()` too.